The backend of an aquarium-care app makes three kinds of calls: one defines the assistant, one sets up the container it works in, and one starts a run. A teammate guesses that only the third call carries any data-handling terms, since the other two look like plain configuration.

On Claude Managed Agents (beta), all three share one status. The applicable endpoints are:

* `/v1/agents`
* `/v1/sessions`
* `/v1/environments`

An environment is the sandbox configuration where the agent runs, and a session is a run that references it. Calls to any of these endpoints are not eligible for HIPAA. They are also not eligible for zero data retention (ZDR), except for self-hosted Managed Agents under Legacy ZDR. The teammate's guess should be corrected: creating an agent or an environment falls under the same status as creating a session.